**Missed the signing key step during the upgrade?**

It can be done later. For an already upgraded self-hosted Claude Managed Agents deployment, the sequence is: halt running work, bring all servers down, remove one database row, and start the new release once more. Docker Compose users work from the directory of the stack that is running and pipe the SQL into the database container:

```bash
echo "DELETE FROM store_config WHERE key = 'worker_token_key';" \
 | docker compose exec -T postgres sh -c 'psql -U "$POSTGRES_USER" -d "$POSTGRES_DB"'
```

The row it removes from `store_config`, to replace the key for signing workers' tokens, is `worker_token_key`.